# Two routes to high impact: cryo-EM tomography and the Foldscope

"Skill 3: Optimization Function Selection" belongs to the scientific-problem-selection skill of the bio-research plugin, in Anthropic's knowledge-work-plugins GitHub repository (file `references/03-optimization-function.md`). It uses the term optimization function for the pair of axes on which a research project's impact is judged. Two of its worked examples reach a strong verdict by different paths.

| | Cryo-EM tomography | Foldscope |
|---|---|---|
| Framework | Technology development | Invention (custom metric) |
| X-axis | Widely used: LOW | Good: MEDIUM |
| Reason | Complex, expensive, specialized | Functional microscopy |
| Y-axis | Critical: VERY HIGH | People: VERY HIGH |
| Reason | Generates data impossible to get otherwise | Millions of students globally |
| Assessment | High impact | Transformative for education |

Cryo-EM tomography earns its rating through depth. Few people use it, but the skill judges that extreme criticality for a niche amounts to high impact. The suggested one-line framing is "Enables 3D visualization of molecular machines in native cellular context."

The Foldscope earns its rating through breadth. Its utility is modest, and the skill multiplies that modest utility by massive reach to call it transformative for education. Here the suggested framing is "Democratizes microscopy for global education."

Neither example scores at the top of both axes. Cryo-EM tomography pairs a LOW with a VERY HIGH, and the Foldscope pairs a MEDIUM with a VERY HIGH. Both fit the principle that the skill names "Either Axis Suffices": a project does not need to do well on both axes of its evaluation framework, only on one.